**Coming back after three weeks away**

Returning from leave, Philippa finds that the Claude sessions for her thesis analysis code were archived while she was gone. She often leaves a conversation untouched for a month and wants it left alone. Her lab partner has the opposite wish and would like quiet sessions cleared away within a couple of days.

The Claude Code VS Code extension archives a session automatically after a number of days without activity, set by `claudeCode.archiveInactiveSessions`. The default is `14`. The accepted day counts are `1`, `2`, `7`, and `14`, and the value `0` turns automatic archiving off. The setting requires extension v2.1.265 or later.

Since the longest interval is 14 days, Philippa searches VS Code's settings for `claudeCode.archiveInactiveSessions` and sets `0`. Her lab partner chooses `2`.